# Decision guide: server-side or client-side refusal fallbacks

Claude can decline a request for safety reasons, and a refused request stops there unless you have opted in to a fallback. The server-side option is the beta `fallbacks` parameter, with which the Claude API repeats the declined request on a fallback model inside the same call. It is the recommended default in `claude-fable-5-2` code, but it is not offered everywhere. Three questions settle the choice for a TypeScript SDK application.

**Which platform receives the request?**

| Platform | What to use |
|---|---|
| Claude API | Server-side `fallbacks` on `client.beta.messages.create` |
| Amazon Bedrock | `betaRefusalFallbackMiddleware` |
| Vertex AI | `betaRefusalFallbackMiddleware` |
| Microsoft Foundry | `betaRefusalFallbackMiddleware` |
| Claude Platform on AWS | `betaRefusalFallbackMiddleware` |

Bedrock, Vertex AI and Foundry do not offer the parameter, and Anthropic's docs do not list it for Claude Platform on AWS. On all four, you register the client-side middleware on the SDK client.

**Is the request part of a batch?** Leave `fallbacks` out of it, because the Batches API rejects the parameter.

**Which form of the parameter do you send?** The form determines the beta value that you may pass in `betas`.

| Form | Accepted beta values |
|---|---|
| Array, such as `fallbacks: [{ model: "claude-opus-4-8" }]` | `server-side-fallback-2026-06-01`, `server-side-fallback-2026-07-01` |
| Scalar, `fallbacks: "default"` | `server-side-fallback-2026-07-01` |

A codebase that uses both forms can standardize on `server-side-fallback-2026-07-01`, since both accept it. A `server-side-fallback-*` value outside these two produces a 400 error.